Allowing every address may look like a quick way to clear `IP validation failed: <ip> is not a private address` from an MCP tunnel proxy's logs, but it leaves no protection against server-side request forgery (SSRF). For MCP tunnels on Claude Platform, in research preview, the fix for a legitimate address is the smallest covering CIDR plus the private ranges other upstream MCP servers use. Outside local testing, avoid putting `0.0.0.0/0` in `upstream.allowed_ips`.